**I have one vendor contract and three readers: finance, our security team and an exec sponsor. What does each one want in a summary?**

The stakeholder-summary skill in the commercial-legal plugin of Anthropic's claude-for-legal repository has an audience table covering all three. By its account, finance cares about total cost of ownership, renewal price risk and off-balance-sheet commitments, and doesn't care about governing law. Security or IT cares about data handling, subprocessors, SOC 2 and where data lives; its "doesn't care about" entry is "Everything else." An executive sponsor wants to know whether the deal is going to embarrass the company and whether legal is a blocker, and doesn't care about the details. The skill's position is that different audiences need different summaries.